**New to Claude Code here. I clicked a slash command in the autocomplete menu and it just showed up in my prompt without running. Did I do something wrong?**

No, that is how the menu is meant to work. Claude Code 2.1.162, released June 3, 2026, changed what a click does in the slash-command autocomplete menu. Clicking a command fills it into your prompt, and you press Enter to run it. In earlier versions the click ran the command immediately, so a tutorial or colleague describing instant execution is describing the behavior from before 2.1.162. After clicking, look over the command in the prompt and hit Enter when you want it to run.